With a signing date close, a deal lead wants all 200 target contracts processed at once. She is surprised to be shown only a handful of rows and asked whether they look right.

That pause is built into the tabular-review skill of the corporate-legal plugin, in Anthropic's claude-for-legal repository. The skill tells Claude not to fan out, meaning launch one sub-agent per document across the full set, on an untested schema (the typed list of columns). Claude is to run 3–5 documents first and show the user the rows. It then adjusts the schema, re-runs the sample and confirms with the user. The stated reason is that this saves the user from a full run that has to be thrown out, so a badly worded column surfaces on a few contracts rather than on all 200.